**Q: I just started in sales and my team lives in LinkedIn Sales Navigator. A colleague mentioned Khalid Saidi's guide plugin for Claude. What topics does it actually get into, and where does its information come from?**

According to its Claude marketplace listing, Sales Navigator Guide by Khalid Saidi covers six areas of LinkedIn Sales Navigator: prospecting, lists, messaging, CRM integrations, admin and billing. That range takes in day-to-day selling work as well as the administrative side of the product. As for its basis, the listing says the guide is drawn from paraphrased notes on Sales Navigator's help articles, so the content is the author's rewording of LinkedIn's help material. The guide is independent and is not affiliated with LinkedIn.